**Interleaved thinking in each thinking mode**

Interleaved thinking means thinking that takes place between tool calls. Its availability on the Claude API depends on the mode. Extended thinking (`thinking.type` of `"enabled"`) provides it only with a beta, and only on certain models. Adaptive thinking (`thinking.type` of `"adaptive"`) includes it with no beta, so thinking between tool calls is always possible there. A request that has been migrated to the adaptive mode should have `interleaved-thinking-2025-05-14` deleted from its betas.